**Q: Our system prompt is huge and assembled from a dozen templates. If prefix_diff.py flags it, do I have to hunt for the difference by eye?**

No. Along with each `MISMATCH`, the script prints an attribution line giving the site of the edit and the first character that changed, with the text before and after:

```text
system[0] changed at char 53: "... Be concise." -> "... Be concise. Current time: 2026-09-02T15:04:05Z."
```

That example points at `system[0]`, where a timestamp was appended at character 53. On Claude API models with preserved thinking (Claude Opus 5.5+, Sonnet 5.5+, Haiku 5.5, Fable 5.1/5.2, Mythos 5.1/5.2), thinking blocks are bound to the content sent before them, so such an edit invalidates replayed blocks. Because these lines quote your content, don't share the output.